Ben shares a Claude Code skill with his infrastructure team. A colleague ran it with fewer values than it expects, and the instructions Claude received still contained the characters `$1`. Ben assumed the gap would simply be blank.

The outcome depends on the kind of placeholder. When no argument exists at a placeholder's position:

- An indexed placeholder such as `$1` stays as literal text.
- A named placeholder such as `$issue` expands to an empty string.

Only the named kind counts as having received an argument in that case. The distinction matters because Claude Code appends `ARGUMENTS: <your input>` to the end of the skill content when arguments were given and no placeholder received one. An unfilled `$1` does not prevent that line, while an empty `$issue` does.